**Two omissions that break a gateway's list of Claude Tag agents**

When a gateway admits Claude Tag agents by list, a missing agent has its requests rejected, and a missing **Control subject** (the reserved agent behind the connection check) makes that check fail. The list therefore needs each agent's full subject and the **Control subject**. The minimum alternative is to accept any subject that starts with `wimse://identity.anthropic.com/org/<your organization ID>/agent/`, with `/agent/` kept in the match. That string is your **Subject prefix**, and this step of federated agent access verification is the subject check.